**Claude Code refused a delete that I actually wanted. Do I have to reconfigure something to get it done?**

No configuration change is needed for a one-off. Wherever Claude Code denies a critical-path removal, which is an `rm` against a target it treats as critical, you can read the full command and run it yourself in your shell.

This works whatever caused the denial. Examples include `dontAsk` mode, which denies these removals by default; a two-minute countdown that ran out in the terminal in `auto` or `bypassPermissions` mode (Claude Code v2.1.281 and later); and a default denial away from the terminal, such as in the Desktop app. Read the whole command before running it.